Ingrid is extending a Claude Code plugin's setup command so that users can also type a size limit, a folder location and a short note. She wonders whether those entries can go straight into the saved configuration.

The implementation notes of `create-settings-command.md`, an example command from the plugin-dev toolkit in Anthropic's claude-plugins-official repository, say to "Always validate user input before writing". They list four checks to run before the settings file is created. The mode must be valid, which in this example means strict, standard or lenient. Numeric fields must be numbers. Paths must not contain traversal attempts. Any free-text fields must be sanitized.

For Ingrid's additions, the size limit falls under the numeric check, the folder under the path check, and the note under sanitizing.